A site reliability engineer hosts Claude Code sessions on her own machines. A session often starts a long build or server process and then goes quiet, and she wants that session kept around while the process is still running.

Claude Code 2.1.311 added two options to `self-hosted-runner` for this: `--hold-idle-file` and `--max-hold-min`. Their purpose is to keep an idle session while the host reports processes that the session left running. The hold depends on that report from her host, so it applies while her machine says the session's leftover processes are still going. She passes both options to `self-hosted-runner` on a build of Claude Code at 2.1.311 or later.